An engineer at a logistics firm is trying Claude through Google Cloud's Vertex AI and wants one small, complete Python request in which Claude has access to a clock function. He has only written plain chat requests so far.

The Claude Academy course on Claude with Google Cloud's Vertex AI shows the shape of a tool-enabled call. A tool is a function that the developer describes to Claude with a JSON schema. The call builds a `messages` list, appends the user's question, and passes the schema:

```python
messages = []
messages.append({
    "role": "user",
    "content": "What is the exact time, formatted as HH:MM:SS?"
})

response = client.messages.create(
    model=model,
    max_tokens=1000,
    messages=messages,
    tools=[get_current_datetime_schema],
)
```

The variable `model` holds the model name, and `get_current_datetime_schema` describes the `get_current_datetime` function. The `tools` line is what enables Claude to use that function.